# Trying a plugin straight from the working folder

Tomás is editing a finance plugin called `expense-reports` and wants to see his changes in a real session without packaging or publishing anything.

Claude Code can load a plugin directly from his working copy. He starts a session with the path to the plugin folder:

```
claude --plugin-dir ./expense-reports
```

Inside that session, the plugin's skills show up prefixed with the plugin's name. His skill at `skills/file-expense/SKILL.md` appears as `/expense-reports:file-expense`. To find out whether the MCP server listed in the plugin's `.mcp.json` is reachable, he runs `/mcp`, which shows the server's connection state.

This checks the plugin in Claude Code only. If colleagues will use it on claude.ai or in Cowork, Tomás needs to test there too, since those apps load a different set of components.